At a car dealership group, advertising manager Priyanka cares far more about a missing legal footer than about a blue that is slightly off. She expects to re-sort any audit report by hand so the urgent items come first.

She can skip that step by telling Claude which rules are mandatory and which are tolerable. In a visual asset audit in Claude Cowork, where Claude checks a folder of images against written guidelines, this goes either in the prompt or in the project instructions. For example:

```
Legal copy is non-negotiable. A hex value within a few points of the guide is acceptable.
```

Given that statement, Claude Opus 5.5 weights legal violations as high priority and near-miss colors as lower. The output arrives already sorted the way Priyanka would triage it.